**Q: What changed about reopening old Claude Code conversations in 2.1.268? I use SessionStart hooks and care about how fast things come up.**

Two delays were removed for `--continue` and `--resume`, the flags that bring back an earlier conversation. First, the conversation now appears immediately rather than waiting for SessionStart hooks. Second, the first message you send no longer re-reads the whole transcript. Both improvements arrived in Claude Code 2.1.268 and apply to either flag:

```bash
claude --continue
claude --resume
```